**Summarizing a codebase in Claude Code with no changes planned**

Sometimes the goal is only to understand a codebase in general terms, with no edits to follow. Claude Code doesn't require plan mode for that. Plan mode is where Claude investigates how it will tackle an implementation and produces a plan of action. For a plain overview, a user can stay outside plan mode and run Claude Code's explore subagent instead.